**I'm new to managing plugins in Claude Enterprise. One version of our plugin is waiting on its content scan. If I switch members to a different version with the API in the meantime, will the waiting one still go live once the scan finishes?**

It won't go live by itself. In the Plugins API, a successful `POST /v1/organizations/plugins/{plugin_id}` changes the served version, which is the one members receive, and it cancels any wait on that plugin.

The version that was waiting for its scan is not lost. It remains stored, but members get it only if someone chooses it. To choose it through the API, call the same endpoint again with that version's ID as `served_version_id`, using an Enterprise Admin API key with `write:plugins`. With content scanning on, it must by then be a version that members can be served.